The WorkOS connector for Claude accepts a range of requests about a user's WorkOS workspace. A user can ask Claude to look up an organization, audit a user's memberships, check an SSO (single sign-on) connection, inspect a Directory Sync (SCIM) setup, or review roles and permissions. The connector also lets Claude make changes, with 300+ operations available across the WorkOS platform.